Going back to a previous self-supplied certificate authority (CA) on a Docker Compose Claude Enterprise MCP tunnel requires its `ca.crt` and `ca.key`. Store the certificate (`sudo cat data/own-ca/ca.crt`) beside the key in your secrets manager, and retain the pair until that CA is revoked. Take this copy solely ahead of the first run of the command below, which replaces the old files.

```bash
sudo install -m 0400 -o 65532 -g 65532 /path/to/ca.crt /path/to/ca.key data/own-ca/ &&
  docker compose run --rm -T setup
```

Executed in the deployment directory (the first host's, when hosts were added), it copies the new CA into `data/own-ca/` and starts the `setup` service.